Six step names make up the record of a finished run of Anthropic's clinical-trial-protocol skill: `00-initialize-intervention`, `01-research-protocols`, `02-protocol-foundation`, `03-protocol-intervention`, `04-protocol-operations` and `05-concatenate-protocol`. The skill's final step writes them to the `completed_steps` list, sets `protocol_status` to "complete", and sets `final_protocol_file` to "waypoints/protocol_complete.md". All three values go into `waypoints/intervention_metadata.json`, one of the skill's metadata files. The skill is in the healthcare plugin of the anthropics/healthcare GitHub repository.